**So in an On-Call Kit paging-log entry, Values holds the numbers and Clause holds the rule that was applied. Have I got that right?**

Yes. In the paging-log template of Anthropic's On-Call Kit (anthropics/oncall-kit), Values records the observed measurement and how long it was sustained, set against the threshold. Clause names which row of the paging table tripped, or which exemption applied, such as a deploy window. The template illustrates both:

```
- Values: {{error rate 3.4%, sustained 7 min (threshold >2% / 5 min)}}
- Clause: {{which paging-table row tripped, or which exemption applied
  ("deploy window 10:00–10:20 — exempt")}}
```

In that sample, a 3.4% error rate held for 7 minutes against a threshold of more than 2% for 5 minutes.